Tomasz, a data engineer at a freight company, has a new laptop. His team uses Claude models through Vertex AI on GCP (Google Cloud), and he wants to run their shipment-summary script locally. He has copied the code over but has not yet signed this machine in to anything.

Authentication with GCP has to come before any access to Claude models on Vertex AI. The Claude Cookbook guide "Retrieval augmented generation", published July 2, 2024, recorded the command for this step in one of its evaluation questions:

```
gcloud auth application-default login
```

Running it authenticates his local environment with GCP. Tomasz runs the command in his terminal first and starts the script afterwards. The step belongs to the Vertex AI route to Claude, where GCP is the service that he authenticates with.